Katana Cloud Inventory includes "Plan purchasing" among the key features in its Claude marketplace listing. The listing says that a user working with Katana in Claude can get sales speed and days of cover (how long stock will last) for a brand or a supplier. After those figures, the user gets the purchase order ready to create.